Roughly 145 rulesets govern how deliveries are routed and handled at Docketly, the 50-person sister company of ABC Legal. None of them is a record in an admin screen. Each is one YAML file kept in git, so a change to a delivery takes the form of a file edit and a pull request. This arrangement underlies the routing-tuning system that ABC Legal CTO Brandon Fuller began at Docketly and that Anthropic's Claude Managed Agents customer story of August 17, 2026 refers to as "deliveries-as-code."